**User messages for the Amazon Bedrock `converse` method**

A user message carries the content you want to feed into Claude on Amazon Bedrock. For the `converse` method of the boto3 Bedrock Runtime client in Python, it is a dictionary with two keys: `role`, set to `"user"`, and `content`, which is a list. Text goes inside that list as an item with a `text` key:

```python
user_message = {
    "role": "user",
    "content": [
        {"text": "What's 1+1?"}
    ]
}
```